The author of an open-source agent library keeps a README table of the Claude features that the library wraps, with a column on data retention for each. His newest row covers letting Claude work on while a slow tool finishes in the background, and he doesn't want to guess at that cell.

The row describes async tools on the Messages API: the application answers a custom tool call at once with a `tool_result` whose `status` is `"running"` and sends the outcome later. Their Zero Data Retention status is given in the feature eligibility table on the API and data retention docs page, so that table is what the cell should link to.

HIPAA readiness is a separate restriction and deserves its own note. In an organization that has it enabled, a request with the wait tool, a running result, or a late result returns a 400 error.